**Isn't Claude Cowork pitched as a first-draft tool, where someone has to redo the output and fill in the real numbers?**

Anthropic pitches it differently. Its deployment guide claims that Claude Cowork delivers "finished deliverables, not drafts that need another pass." The examples it offers include a financial model with formulas that tie and a competitive teardown with cited sources.

As for figures, the guide says the numbers and names come straight from the source, because Cowork pulls directly from an organization's systems of record. It names Google Drive, Excel, PowerPoint, Slack and Teams among those systems. These are Anthropic's own claims about the quality of Cowork's output.